**Q: Retiring a Workspace via Anthropic's beta organization API. Which endpoint?**

Use the Archive Workspace operation. In the beta organization API on the Claude platform, you archive a Workspace by sending a `POST` request to the Workspace's own path with `/archive` added at the end:

```
POST /v1/organizations/workspaces/{workspace_id}/archive
```

Put the Workspace's ID in place of `{workspace_id}`. The `/archive` suffix matters, since a `POST` to `/v1/organizations/workspaces/{workspace_id}` without it is the Update Workspace call. Archiving is one of the five Workspace operations, alongside list, create, get and update.